`Metadata.builder()` in the Anthropic Java SDK exposes `putAdditionalProperty()`, the method that nested header, query parameter and body classes use for undocumented parameters in a Claude API request:

```java
Metadata metadata = Metadata.builder()
    .putAdditionalProperty("secretProperty", JsonValue.from("42"))
    .build();
```

The resulting object is passed to `.metadata(...)` on a `MessageCreateParams` builder, and calling `_additionalProperties()` on that nested object reads the extra properties back. As with the other `putAdditional` methods, the data passed in should come only from trusted input, for security reasons.